MakeBox Telegram Bot MCP, MakeBox AI's Claude plugin for Telegram bots, includes three components. The first, Makebox Telegram, connects to tg.makebox.ai. The second, telegram-bot-publishing, sets up and manages a Telegram bot through MakeBox. The third, telegram-publishing-specialist, assists with authorized Telegram bot content by reviewing drafts and destinations before a publication that the owner has approved.